Most of the code in a language-tutoring app has nothing to do with teaching. It calls the Claude Messages API, picks out tool requests, runs a dictionary or conjugation lookup, catches exceptions, packages the answers and calls Claude again. Each new tool adds more of this plumbing and more chances for a type mismatch.

The SDK's tool runner is the abstraction meant for this work. It automatically handles three things for tool use: the agentic loop, error wrapping, and type safety. The agentic loop is the repeated cycle of receiving `tool_use` blocks (Claude's requests) and returning `tool_result` blocks (the answers).

Keeping a manual loop means the developer carries those duties, including returning one `tool_result` per `tool_use` block, matching them by `tool_use_id`, and flagging failures with `is_error`. Adopting the tool runner moves the loop and the error wrapping into the SDK.